**Unreadable, irrelevant or informational: one rating, three reasons**

An unreadable setting, a control that does not apply and a control that only reports a value all get the `rating` `descriptive` in Claude Compliance API Security posture results, and the Security posture page shows each as Descriptive. Only `status` tells them apart. An information-only control, such as Allowed email domains in this abridged entry, has the status `descriptive`:

```json
{"id": "allowed_invite_domains", "status": "descriptive", "rating": "descriptive"}
```

A control that does not apply to the organization has `not_applicable`. When its setting, or a setting that decides whether it applies, could not be read, the status is `not_evaluated`.